**Q: Why does Claude want my mobile number just to make an account? I assume it's so they can send me marketing texts.**

That assumption is wrong. Anthropic asks new Claude users to verify a phone number because it helps prevent spam and abuse. The number has one use, which is account verification: a code is texted to it when you create your Claude account, and you enter that code to show the number is one you can access. Your phone number is not used for any other purpose, so marketing is not the reason it is collected.